**Q: Must the two models be different? For a control run in my experiment I'd like the adviser to be identical to the model doing the work.**

They can match. With the Claude API's advisor tool (beta), the executor is the model in the top-level `model` field and the advisor is the model it consults for guidance. Every executor in the compatibility lists accepts its own model as advisor, with one exception: Claude Haiku 4.5, which isn't a supported advisor for any executor.

So Claude Opus 4.6 can consult `claude-opus-4-6`, and a Claude Sonnet 5.6 executor can use this Python tool definition:

```python
tools = [
    {
        "type": "advisor_20260301",
        "name": "advisor",
        "model": "claude-sonnet-5-6",
    }
]
```

A Haiku 4.5 control run needs a different advisor, since self-pairing there fails with a `400 invalid_request_error`.